**Q: Redesigning our login screen. Can I drop the password form, put up one Claude button, and call it finished?**

Add the button, but give every account a second way in. Some people in Claude Enterprise organizations can't use signing in with Claude (a Beta Service), and that includes people who originally signed up with it. With Claude as the sole method, they'd be locked out.

As for the button, place a Claude sign-in button on the login page and run the same sequence on every click:

1. Send the user to Claude.
2. Exchange the returned code for an ID token.
3. Find the user's account, or create one if none exists.

Step 3 is why a single button serves both new and returning users.